**Questions about macOS and the computer-use-best-practices quickstart**

The project discussed here is "Computer and Browser Use with Claude", found under computer-use-best-practices in Anthropic's anthropics/claude-quickstarts repository.

*Does it run on Linux or in a container?*
No. It is a pedagogical demo that runs locally on macOS without Docker. Key handling, `sandbox-exec` and the `pyautogui` backend are all specific to the Mac, and the README puts a Linux or containerized variant out of scope.

*Is the Python that comes with macOS enough?*
It is not. The bundled `python3` is 3.9, while the project requires 3.11 or newer. Install a later interpreter first, for example with `brew install python@3.13` or the python.org installer, and build the environment from it, as in `python3.13 -m venv .venv`.

*Which permissions does the terminal need?*
Screenshots need Screen Recording, and control of the mouse and keyboard needs Accessibility. Both are under System Settings → Privacy & Security. The agent's preflight opens the panes on the first run, and these commands open them directly:

```bash
open "x-apple.systempreferences:com.apple.preference.security?Privacy_ScreenCapture"
open "x-apple.systempreferences:com.apple.preference.security?Privacy_Accessibility"
```

*What comes after granting them?*
The terminal has to be fully quit and reopened so that macOS picks up the change.

*Why does a "bypass the system private window picker" dialog appear when Screen Recording is already on?*
On macOS 15 (Sequoia) and later, this separate dialog is a macOS-level reauthorization for legacy screen-capture APIs, and it is independent of that toggle. It shows at the agent's first screenshot and roughly once a month thereafter. Click Allow.